Two links got swapped in the onboarding packet for a customer-survey analysis tool. A new analyst clicked the one meant to show Claude Opus 5's chat instructions and landed on safety test material instead. The developer who wrote the packet had assumed the similar names pointed to one thing.

They are separate documents. The system prompt is the one Claude Opus 5 uses on claude.ai and the Claude apps; it is found at https://platform.claude.com/docs/en/release-notes/system-prompts/overview#claude-opus-5. The system card deals with safety evaluations and deployment decisions for Claude Opus 5; it is hosted at https://www.anthropic.com/claude-opus-5-system-card.

Fixing the packet means labeling each link by the question it answers. "What prompt does the model use in the Claude apps?" goes to the system prompt. "How was it evaluated for safety, and what was decided about deploying it?" goes to the system card.